Three taps in the Claude app for iOS or Android lead to a review of your recent Claude usage. The first is the menu button at the top left. The second is your picture or initials at the bottom of that menu, which opens Settings. The third is "Reflect," which brings up the monthly recap. If nothing appears, confirm that memory is turned on and that your plan is Free, Pro, Max, or Ultra rather than Team or Enterprise. The feature's gradual rollout can also mean checking back later.